**Q: We're a large company with very different divisions. Shouldn't each business unit write its own goal for the Claude Enterprise rollout?**

No. Whatever the size of the company, a Claude Enterprise rollout objective should name a single company-wide ambition. Make it specific: describe what it looks like and how you will communicate that vision to employees. The differences between your divisions still get handled, just later and by other means. Unit-level nuance enters through rollout phasing and through the audiences you measure for, not through per-unit goals. Pair the ambition with any constraints particular to your company or its teams, which form the objective's second half.